**Q: If I set `expires_in_seconds` on an upload to Claude's Files API, can I treat the file as certainly erased at that moment?**

You can't assume that. Expiry in the Claude Files API isn't a guaranteed-deletion control. The parameter sets when a file expires, anywhere from 3,600 seconds (1 hour) to 7,776,000 seconds (90 days) after upload, and a Messages API request that references the expired file fails. That failure shouldn't be read as a promise of deletion.

Before relying on expiry for data handling, read the File expiration section of the Files API documentation on platform.claude.com.